A developer adding Claude-written product descriptions to a furniture store's AWS backend is confused. Two colleagues both told him to use Claude through Bedrock, yet they sent him links to different guides with nearly identical titles, and he suspects one is a duplicate.

Neither is. Amazon Bedrock, the partner-operated AWS platform for Claude, has two documented Claude integrations:

- Claude **in** Amazon Bedrock, identified as `bedrock-mantle`
- Claude **on** Amazon Bedrock, identified as `bedrock-runtime`

Because the titles differ by one preposition, the identifier is the more dependable label. He should ask which of `bedrock-mantle` or `bedrock-runtime` the team means, then follow the guide for that integration. A third AWS option, Claude Platform on AWS, is separate from both Bedrock integrations and is operated by Anthropic.